**Why a grant meant for one workspace reaches the others**

An administrator intends to give a reporting service access to a single workspace and finds that the grant covers the staging and production workspaces in that project as well. With Claude Managed Agents (beta) on Claude Models on Google Cloud (Anthropic managed), this is the expected behavior. Access comes from a Google Cloud IAM role, whose reach is all workspaces in the Google Cloud project. Keeping the service apart from more trusted workloads and their vaults of credentials takes a project of its own.